A lab technician's Linux machine runs two X11 displays: number 0 for her own desktop and number 1 for the instrument software she wants Claude to operate. She needs a way to say which display the tool is meant for.

Version `computer_20241022` of the computer use tool, in the Claude API's beta Messages endpoint, has a field for this. `display_number` is the X11 display number for the display, for example 0 or 1. It is optional, it may be null, and its minimum is 0, so negative values are out of range. She adds it beside the four required fields:

```json
{
  "type": "computer_20241022",
  "name": "computer",
  "display_width_px": 1024,
  "display_height_px": 768,
  "display_number": 1
}
```

The width and height, given in pixels, stay required whether or not `display_number` is set.